Federated agent access in Claude Tag leaves Anthropic holding no long-lived credential for your systems. Each call carries a short-lived signed token, which means there is no key of yours to rotate or to leak. The keys that do rotate are Anthropic's own signing keys. Anthropic handles that rotation, and a system that verifies the tokens follows the keys as they change.